**Who created, changed or archived a service account**

Finding out who acted on a service account is possible from the list that the Anthropic Terraform provider returns. The responsible actor is recorded as a tagged ID prefixed with either `user_` or `svac_`. For archiving, that ID is in `archived_by_actor_id`; for the most recent update, it is in `updated_by_actor_id`; for creation, it is in `created_by_actor_id`. These attributes belong to the `items` entries of the `anthropic_service_accounts` data source.